Intake in the ip-legal `/clearance` skill (Anthropic's claude-for-legal repository) is a single batch of five questions, asked once before the trademark triage. Claude asks for the proposed mark (exact spelling, stylization, and whether it is a word mark, logo or both); the goods or services; the Nice classes, the international trademark classes, which Claude suggests and confirms before searching if the user doesn't know them; the jurisdictions (US / EU / UK / Madrid / specific countries, defaulting to `Registered in` from the practice profile); and how the mark will appear in use, including taglines, adjacent product names, trade dress and design elements.